`session.status_idle` and `session.status_idled` are two similar names in Claude Managed Agents (beta) that belong to different things. The first names a session event, which you find by listing a session's events. The second names a webhook, which fires every time a session goes idle. The webhook fires for any reason a session idles; waiting for approval is one example.

```
event:   session.status_idle
webhook: session.status_idled
```